**When an agent reads too much**

An agent equipped with search or document tools may pull in more material after moving from Claude Opus 5.5 to Claude Opus 5.6, at times more than the job calls for. This happens on some tasks only. Outside of coding, developers who see it can apply Anthropic's pattern for keeping research focused, which opens the system prompt with these lines:

```text
Keep each tool output small. Use narrow search terms and print only the few lines or the one section you need. Widen only if the first look misses. The reader sees only your final answer, not your research, so anything you found and left out is lost to them.
```